**Budgeting for the reviewer's input ahead of time**

Forecasting spend for an agent that consults a stronger model takes two counts rather than one. The first, made for the executor model, covers just what that model reads on its opening iteration. The second submits identical messages but names the advisor model in `model`, which gives an approximate figure for the advisor. Both use the Claude API's token counting feature, `client.beta.messages.count_tokens()` in the Python SDK, which does not include the beta advisor tool's (`advisor_20260301`) own tokens by itself.